Enterprise Frontier Safeguards (EFS) depends on the workspace that a Messages API request passes through, and that workspace is whichever one the request's credential acts on. For a company offering EFS to customers on Claude Platform, this means a request sent with a credential acting on the wrong workspace can still succeed, only without EFS. Success therefore isn't evidence of coverage. The thing to check is which workspace the credential acts on.